**Why an old task started running again in Claude Code**

If opening an old background session row made Claude Code launch a task from weeks ago instead of resuming a conversation, the session's saved transcript had been cleaned up and the installed version re-ran the original prompt in its place. That was the behavior of releases earlier than v2.1.248. Newer versions stop and show an error saying the saved conversation is no longer on disk, rather than repeating the prompt without asking.